Experimental features and new model capabilities can be used on the Claude API ahead of their arrival in the standard API. The request-level mechanism that gives this access is the beta header. Since Claude Managed Agents is still a beta product, sending the header once is not enough, and each call to one of its endpoints needs it. The required value is `managed-agents-2026-04-01`, unless the page for the specific feature being called gives other header instructions.